For the purposes of archiving, `requires_action` is an idle state in Claude Managed Agents (beta) multiagent sessions. A subagent thread in `requires_action` is parked on a pending tool call, for example one awaiting the client's approval or a custom tool result. Since archiving needs an idle thread and this state qualifies, the client can archive the thread as it stands, with no `user.interrupt` beforehand. The exception is a thread that belongs to a dynamic workflow run: it stays unarchivable while that run is open.